**We turned on the Resumable Messages beta, and our old `pause_turn` continuation code now gets 400s. What changed?**

The way you continue changed. Resumable Messages is a beta feature of the Claude Messages API that lets one turn span several requests. Without it, you continue a `pause_turn` response (a server-tool loop that reached its iteration limit) by sending the content back as an `assistant` message. Once a request enables Resumable Messages, you continue the paused response with its resumption token. A continuation request that has the beta enabled but carries no token can return a 400 error, which matches what you're seeing if your existing code never sends one. Update the pause handler to pass the token for these requests.